`requires_action` is the stop reason that a Claude Managed Agents (beta) session reports when it goes `idle` because it needs your client. During a workflow run, which is an execution of a program that the agent wrote to run many agents in session threads, two things have to be true for it to appear: no thread is working, and a thread is waiting on your client. Silence alone doesn't produce it. While the run is running, expect the status to remain `running` even at moments when none of the threads is working.